**Our workspaces each have their own setup. Is there a Terraform resource for a webhook that covers the whole Anthropic organization instead of one workspace?**

Yes. The Anthropic Terraform provider, installed from the source address `anthropics/anthropic`, has a resource called `anthropic_beta_organization_webhook`. It represents a webhook endpoint that belongs to the organization itself rather than to any one of the organization's workspaces. The endpoint is an HTTPS URL, and for each event it subscribes to, that URL receives a signed request. The provider is public beta software, so breaking changes that require configuration updates may come as development continues.